A podcast-hosting service generates episode descriptions, chapter titles and show notes through several calls to the Claude API. Hosts say publishing feels slow, and the lone backend developer has started scattering timer statements through the code to find out which step is holding things up.

The Claude API skill can do this measurement. In Claude Code, the developer runs:

```
/claude-api latency-optimize
```

The command measures where the application waits for the Claude API, which answers the developer's question about which part of the publishing flow costs the time. Latency, the time a model takes to process a prompt and produce output, depends on factors such as model size, prompt complexity and the underlying infrastructure, so measuring shows where effort should go. The same command also tests changes that shorten the wait without lowering output quality.